A support agent or a solver that takes one question after another may seem to need each answer graded, especially when accuracy is important. In the Claude Managed Agents beta, the guidance is to skip that: do not define an outcome with `user.define_outcome` for each answer, do not add checker agents, and do not build a client loop that re-checks replies. Such agents, along with Q&A and ordinary conversational sessions, are driven with plain `user.message` events.